**One dropdown, two different ideas**

A developer is adding a settings screen to a code review bot built on the Claude API. She wants a single menu for how hard Claude works, and she lists `adaptive` next to `high` as if they were points on one scale.

They belong to separate concepts. Thinking is the work that Claude does before it answers. Effort sets how many tokens Claude spends on the whole response, which includes how often and how deeply it thinks. The value `high` is an effort level, while `adaptive` is a thinking type and not an effort level.

With adaptive thinking, Claude determines for each request whether to think. Her menu should list only effort levels, with the thinking type configured separately. When reviews seem shallow, raising effort is the first change to try.